A developer porting Model Context Protocol (MCP) code to Rust will find no counterpart to the conversion helpers that the Anthropic Python or TypeScript SDK offers, since client-side MCP helpers are absent from the Rust SDK. For a remote server's tools, the route is the MCP connector, a beta Messages API feature that needs no separate MCP client. Define the server in the `mcp_servers` parameter and add a matching `mcp_toolset` in `tools` on each request.